**Why git hooks run for `/ship`'s commit but not for later ones**

Your repository's git hooks fire on the commit and push that `/ship` makes, and Claude Code executes those commands and the pull request command itself, outside the sandbox. The same hooks are skipped for Claude's fetches, merges, commits and pushes on watch turns that no message from you started. The watch is the continuing pull request work from `/ship` or `/steward`. On those turns, Claude writes these commands with a `core.hooksPath` setting:

```text
git -c core.hooksPath=/dev/null push
git -c core.hooksPath=//./NUL push
```

The second line is the native Windows form.